A sheet-music transcription team already has a job scheduler and would rather add one small task than new infrastructure. It wants a chat ping whenever Anthropic drops a new file about flagged messages.

Scheduled listing fits. In Enterprise Frontier Safeguards (beta) on Claude Platform, Safety Cases (requests to investigate messages) land in `review-cases/` of the Case bucket, and Safety Notice files (Anthropic's messages about cases) land in `review-notices/`.

On Amazon S3, the recurring job lists both prefixes with `ListObjectsV2`, compares each list with the previous run's list, and alerts on each new object. The bucket itself stays unchanged.

On Google Cloud Storage, both prefixes sit inside a folder named after your Anthropic organization ID. The job calls the JSON API's `Objects: list` method on `<organization ID>/review-cases/` and `<organization ID>/review-notices/`, then alerts on each new object.